**Q: First run, so no journal file exists yet. Must I create one before starting Anthropic's orchestration-mode script? And what if the directory isn't writable?**

No setup is needed. The Claude API orchestration-mode example (Python) keeps subagent results in a local JSON journal, and its loader treats a missing, unreadable or invalid file as empty:

```python
def _load_journal() -> dict:
    try:
        with open(JOURNAL_PATH) as file:
            return json.load(file) or {}
    except (OSError, json.JSONDecodeError):
        return {}
```

Write failures don't stop the run either. If saving raises `OSError`, the `journaled` helper logs it and still returns the computed result:

```python
except OSError as error:
    print(f"[journal] write failed: {error}", file=sys.stderr)
return result
```

The result reaches the orchestrator, but because it was not recorded, a later rerun computes that subtask again.